A contractor wiring two integrations for a hotel group's Claude Enterprise organization reads their setup notes. The activity-log collector asks for a "Compliance Access Key", and the spending report asks for an "Analytics API key". She assumes these are two more key types, each with its own creation screen.

Both names refer to an Enterprise Admin API key, the credential that manages and reports on a Claude Enterprise organization. The label depends on the scopes, which are the permissions selected for the key. When a key holds only Compliance API scopes, it is also called a Compliance Access Key. When it holds only `read:analytics`, it is also called an Analytics API key.

For a single organization, both keys come from the **Keys** section of API settings in claude.ai. One gets only Compliance API scopes, and the other gets only `read:analytics`.